**Building a model allowlist for slow-tool agents**

*I'm hardcoding the model IDs that our agent may use when it answers tool calls now and delivers results later. Which IDs belong in the config?*

That pattern is called async tools on the Messages API, and Claude Opus 4.8 and newer models support it:

- Opus: `claude-opus-5-6`, `claude-opus-5-5`, `claude-opus-5`, `claude-opus-4-8`
- Sonnet: `claude-sonnet-5-6`, `claude-sonnet-5-5`, `claude-sonnet-5`
- Haiku: `claude-haiku-5-5`
- Fable: `claude-fable-5-2`, `claude-fable-5-1`, `claude-fable-5`
- Mythos: `claude-mythos-5-2`, `claude-mythos-5-1`, `claude-mythos-5`

Older models return a 400 error for the wait tool, a running result, or a late result. A hardcoded list won't include models released after these, so on the Claude API check any newer model by reading `capabilities.async_tools.supported` from the Models API.